At three in the morning an on-call engineer watches a fault in a minor reporting feature take down a whole booking platform. Routine updates already require switching the entire system off. He wants to know how one failure can be kept from spreading.

Anthropic's Code Modernization Playbook says modern architectures improve resilience by isolating potential failures, so that an issue in one service no longer cascades through the entire system. It names three patterns that maintain service availability even when individual components fail: circuit breakers, retry logic and graceful degradation. The playbook describes the result as a change from brittle systems, which need complete downtime for updates, to "antifragile" systems, meaning ones that grow stronger through controlled failure and continuous improvement.